**Q: Our stack lives on AWS. As far as I know, Bedrock is the only way to use Claude's Messages API there. Still true?**

No, Bedrock is not the only route. Three AWS offerings support the Messages API, the interface for sending prompts directly to Claude models:

- Amazon Bedrock
- Amazon Bedrock (bedrock-runtime)
- Claude Platform on AWS

Two of them carry the Bedrock name and are listed as separate platforms, while the third, Claude Platform on AWS, is the one your assumption leaves out. On all three, the Messages API is stable and has the status "Available" for all Claude models, so Messages API support doesn't narrow your choice among them.